An analyst opens Claude Desktop one morning and finds a banner at the top of the app reading "Claude may stop connecting to some older servers". She worries that her connection to the team's code repository has failed and files a help ticket before trying anything else.

The banner is an advance warning of a security change in Claude Desktop, not an error report. Nothing is broken when it appears. It also shows up even when none of the organization's servers is affected, so seeing it doesn't prove that any server needs work. If she opens the notice's **Details** window, its title is either **Some servers may need an update** or **An upcoming change for some servers**; both belong to the same notice. The notice's steps apply to Claude for Government and Claude Desktop on third-party (3P), and servers should be ready by January 4, 2027.